**Lecture excerpt: why a Claude request in Microsoft Foundry needs two names**

A request to Claude in Microsoft Foundry identifies two separate things, because Foundry is built on two levels. The upper level is the *resource*, which holds security and billing configuration. The lower level is the *deployment*, an instance of a Claude model that the API calls. A resource can hold one deployment or several.

Each level gives the request one name. The resource name fills the `{resource}` slot in endpoints such as `https://{resource}.services.ai.azure.com/anthropic/v1/*`. The deployment name is the value of the `model` parameter.

The order of setup follows from this nesting. A deployment lives inside a resource, so the resource comes first: open the Foundry portal at `https://ai.azure.com/`, create a resource or select an existing one, and write down its name. There are two routes to a new resource. You can create it directly, or you can create a Foundry project, which brings a resource into being for you. On either route, pick an Azure region in which the Claude model you intend to use is available. Next, deploy the model inside the resource. Finally, open the deployment's **Details** tab and collect the **Target URI** (the endpoint URL) and the **Key** (the API key) for your API calls.

The two levels also explain how one model can serve several purposes. Suppose a chat feature and a report generator use the same Claude model but should have separate configurations or rate limits. You deploy that model twice under different names, for example `chat-claude` and `reports-claude`. Both deployments can sit in one resource, under its security and billing setup. The chat feature passes `chat-claude` in `model`, and the report generator passes `reports-claude`.